# Briefing: logs, dumps and state queries in the Zoom Meeting SDK for Windows

This briefing collects the diagnostic tools listed in the Windows Meeting SDK reference of the partner-built Zoom plugin, part of Anthropic's knowledge-work-plugins repository.

**Logging and crash dumps**

These settings are fields of `InitParam`, the SDK's initialization parameter structure. `enableLogByDefault` turns logging on and `enableGenerateDump` turns crash dumps on. The log file size is set in MB through `uiLogFileSize`, which defaults to 5. A custom log folder path goes in `strLogFileFolder`.

**Actions that report an `SDKError`**

`SDKError` is the SDK's error code type, with `SDKERR_SUCCESS` meaning success. These methods return it:

- On `IAuthService`: `SetEvent(IAuthServiceEvent*)`, which sets the auth callback, `SDKAuth(AuthContext&)`, which authenticates with a JWT, and `LogOut()`.
- On `IMeetingService`: `SetEvent(IMeetingServiceEvent*)`, `Join(JoinParam&)`, `Start(StartParam&)` and `Leave(LeaveMeetingCmd)`.
- On `IZoomSDKRenderer`: `setRawDataResolution(ZoomSDKResolution)`, `subscribe(uint32_t userId, ZoomSDKRawDataType)` for subscribing to video, and `unSubscribe()`.

**Queries that report state**

Each of the three interfaces also has two methods that return information rather than an error code.

| Question | Method | Returns |
|---|---|---|
| What is the auth status? | `IAuthService::GetAuthResult()` | `AuthResult` |
| What is the account information? | `IAuthService::GetAccountInfo()` | `IAccountInfo*` |
| What is the meeting status? | `IMeetingService::GetMeetingStatus()` | `MeetingStatus` |
| What is the meeting information? | `IMeetingService::GetMeetingInfo()` | `IMeetingInfo*` |
| Which resolution does the renderer have? | `IZoomSDKRenderer::getResolution()` | `ZoomSDKResolution` |
| Which user ID is subscribed? | `IZoomSDKRenderer::getSubscribeId()` | `uint32_t` |